**Q: Total beginner here. I don't know what to type to Claude, and I'd really like it to work with my own documents. Where do I learn that?**

Look at Getting started with Claude on Claude Academy. It covers three things: what Claude can do, how to write your first prompt (the message in which you tell Claude what you want), and how to set up a task with your own files and tools. The second topic answers your question about what to type, and the third deals with bringing in your documents. It's listed under "Start here" in the "Claude for personal use" collection.